Before moving a self-hosted Claude Managed Agents server off its built-in roles, take stock of the agents that it runs at set times. Those jobs, known as scheduled deployments, will quit running after the change, and nothing will warn you that they did. The cause is that the feature is unavailable when your own authorization service replaces the built-in roles. To keep a job such as a nightly report going, set up cron or a similar scheduler to start each session instead.